**Worked example: a read-only access report for Claude Enterprise**

An administrator of a Claude Enterprise (claude.ai) organization wants a report showing each member, the groups in the enterprise, and what the custom roles on those groups permit. The report changes nothing, so a single Enterprise Admin API key with `read:org_audit` is sufficient. That read-only scope can call every user management `GET` endpoint in the Admin API.

The report is assembled in three passes.

```text
# People
GET /v1/organizations/users
GET /v1/organizations/users/{user_id}

# Groups
GET /v1/organizations/rbac_groups
GET /v1/organizations/rbac_groups/{rbac_group_id}
GET /v1/organizations/rbac_groups/{rbac_group_id}/members

# Custom roles
GET /v1/organizations/rbac_roles
GET /v1/organizations/rbac_roles/{rbac_role_id}
GET /v1/organizations/rbac_roles/{rbac_role_id}/permissions
```

The first pass lists members; the same collection endpoint can find one person by email. The second lists groups, and group reads reveal which custom roles are attached to each. The third lists the roles, and the `/permissions` path returns what a given role grants. Joining the passes matters most for members whose organization role is `managed`, because their permissions come from the custom roles attached to their groups.

Several of these paths also accept writes, which this key does not cover. `POST` on a member's path changes the role and `DELETE` removes the member. `POST` on `rbac_groups` creates a group, while `POST` and `DELETE` on one group's path rename and delete it.

If the administrator later asks for usage and cost figures, those come from elsewhere: the Usage and Cost Analytics API, which Claude Console organizations can use too, or the Claude Enterprise Analytics API.